**Which key for uploading plugin versions to Claude?**

An Admin API key that carries the `write:plugins` scope. That is the credential accepted by Create Plugin Version (`POST /v1/organizations/plugins/{plugin_id}/versions`), the Claude Plugins API endpoint that adds a new version to an organization-owned Plugin. Both parts matter: it has to be an Admin API key, and `write:plugins` has to be among its scopes. With cURL, send it as a bearer token:

```bash
-H "Authorization: Bearer $ANTHROPIC_API_KEY"
```

The Plugins API is limited to Claude Enterprise organizations. Claude Platform (Claude Console) organizations and organizations with HIPAA readiness enabled can't use it.